The Carta integration for Claude brings cap table and investor data directly into an AI workflow. A cap table, or capitalization table, records who owns a company's equity. According to Carta's listing on the Claude marketplace, users can ask questions, run scenarios and uncover insights without context switching, meaning without moving between separate tools. The listing also claims that the user's Carta data "remains secure and integrated."